Someone about to link financial data to Claude may want to know whether the connector can move money or alter an account. Belvo's listing in the Claude marketplace answers that for its own product: "Secure access: Belvo reads your data and can refresh your connections, but never moves money or changes your accounts." Reading data and refreshing connections are the two things that statement allows. It is Belvo's claim about the Belvo MCP connector.